**Does Bulk Photo & Video Upload for Etsy help pick a listing's lead image, and write image descriptions too?**

Yes, one skill covers both jobs. In the Bulk Photo & Video Upload for Etsy plugin, `main-photo-and-alt-text` chooses the main photo of an Etsy listing and writes alt text, the written description of an image, for the listing's photos.

The plugin's Claude marketplace page names the situations the skill is designed for. It applies when a seller asks which photo should be first, when the seller wants to change the main image, and when alt text or image descriptions are needed.